A developer writing a Python command-line tool wants users to watch a file's contents appear in the terminal as Claude composes them, then receive the finished arguments.

Fine-grained tool streaming on the Claude API sends tool input without server-side buffering or JSON validation. In the Python SDK, `"eager_input_streaming": True` goes in the tool definition beside `name`, `description` and `input_schema`:

```python
client = anthropic.Anthropic()

with client.messages.stream(
    max_tokens=65536,
    model="claude-opus-5-6",
    tools=[{
        "name": "make_file",
        "description": "Write text to a file",
        "eager_input_streaming": True,
        "input_schema": {
            "type": "object",
            "properties": {
                "filename": {"type": "string"},
                "lines_of_text": {"type": "array"},
            },
            "required": ["filename", "lines_of_text"],
        },
    }],
    messages=[{
        "role": "user",
        "content": "Can you write a long poem and make a file called poem.txt?",
    }],
) as stream:
    for event in stream:
        if event.type == "input_json":
            print(event.partial_json, end="", flush=True)
    final_message = stream.get_final_message()

for block in final_message.content:
    if block.type == "tool_use":
        print(f"Complete tool input: {block.input}")
```

Each `input_json` event holds one fragment in `partial_json`, printed on arrival. After the loop, `stream.get_final_message()` returns the assembled message, and `block.input` on each `"tool_use"` block holds the complete input.